`CLAUDE.md`, the contributor guide of the `anthropic-sdk-typescript` repository, states that "Runtime behavior is the contract." A change in runtime behavior that users could depend on is breaking, even if every signature stays the same and no check detects it. The file adds two rules for new features: when a new feature is switched off, requests, responses and errors match what they were before the feature existed, and any new implicit behavior comes with a way to disable it.